# Exercise: find the errors in a reply about streaming on the Claude API

**Problem.** A developer writes, "I'd like to try streaming to shorten the wait in our Claude API application." A colleague answers:

> "Streaming adds no cost, so it's safe, and there is nothing to test. Before we touch it, though, let's do a full latency optimization pass over the whole application."

Identify three mistakes and rewrite the reply.

**Solution.**

*Mistake one: reasoning from price to behavior.* "Adds no cost" is a statement about dollars. A change can leave the bill exactly where it was and still alter what the model answers. Before a check has been run, the most the colleague may say is that the change is "least likely to change the answers", and that phrase has to come with what would check it.

*Mistake two: exempting streaming from testing.* Streaming, caching and limits are held to the same rule as every other latency change, because every workload differs. None may be called "free" or "safe" until the project's eval, its test of answer quality, shows that quality held on this workload.

*Mistake three: postponing the idea.* The developer brought one proposal, which can be tried first with no complete procedure ahead of it. Should the time turn out to lie where streaming can't reach, a measurement is the way to show it.

**Rewritten reply.**

> "Let's try streaming first. I'd class it as least likely to change the answers, and our eval is what would check that. We'll time it beside the current setup in the same run. If most of the wait is somewhere streaming can't reach, I'll show you the number."